Claude Academy's tutorial on data handling and AI use policy for nonprofits tells an organization where to begin a Claude rollout: by putting in writing how to use AI safely at work and what the guardrails are. Training and use cases are part of a rollout too, but they follow this written step. The tutorial builds the foundation in three phases and covers both the Team and Enterprise plans. It is written for Team, with callouts where Enterprise differs.